**We're scheduling several hundred Zoom meetings in one batch, all under a single host. If we send the requests slowly enough, will they all go through?**

Pacing alone won't solve it. The Zoom REST API has a hard per-user limit of 100 meeting creates/updates per day, and the Zoom plugin's `build-zoom-rest-api-app` skill says that this limit is not related to rate limits. Slowing your requests helps with the per-second limits, but one user still gets only 100 for the day. For bulk operations, the skill recommends distributing meeting creation across host users, so your batch of several hundred should be split among multiple hosts and not assigned to one.